**`TaskGet` and `TaskList` in the TypeScript Agent SDK**

`TaskGet` returns full details for the one task named by `taskId`, or `null` when that ID is not found. `TaskList` takes an empty object and returns a snapshot of all tasks in the current list.

```typescript
type TaskGetInput = {
  taskId: string;
};

type TaskListInput = {};
```

Both belong to the Task tools. From SDK v0.3.268, those are available by default only on Claude Opus 4.7, Claude Sonnet 4.6, Claude Haiku 4.5 and earlier models, with an opt-in required elsewhere.